Analysts using a data notebook can ask its Claude side panel for SQL, emails, essays or anything else. The vendor wants to switch on Enterprise Frontier Safeguards (EFS) for every account at once, then finds that some accounts aren't eligible.

The side panel is a promptable offering on Claude Platform, meaning the vendor's customers (end customers) give open-ended instructions and get open-ended output. They hold something close to general API access and choose what Claude is used for. For that reason, each end customer must be eligible for EFS at the point when the vendor first serves them with it. Eligibility for zero data retention (ZDR), offered on certain models, follows the same rule. The vendor doesn't have to drop the remaining accounts: it can keep serving them with standard data retention and human review.